`kind.type` classifies a Safety Notice, which is a message that Anthropic sends in Enterprise Frontier Safeguards (beta) about your Safety Cases or your organization. It holds `response_requested` for a request to respond, `warning` for a warning, or `question` for a question.

```json
"kind": { "type": "response_requested" }
```

Answer a notice of this first kind by writing your response file, the JSON that reports your team's findings on the Safety Case. A `question` takes another route: get in touch with your Anthropic account team.